A Claude API request that includes files may be billed for execution time although no code was run through a tool call. The cause is that the files are preloaded onto the container whether or not a call follows. This rule belongs to the code execution tool under time-based billing, the mode that applies when the tool is used without web search (`web_search_20260209` or later) or web fetch (`web_fetch_20260209` or later).